**Q: I saw "BYOP" in the Zoom plugin's cobrowse material. Does that mean Zoom hands my app a PIN in a fixed format that I have to use?**

No, it means the opposite. BYOP stands for Bring Your Own PIN. The BYOP Custom PIN example page in the `cobrowse-sdk` skill describes it as a mode that gives you control over how the PIN is generated and what format it takes, within your own application flow. That skill belongs to the partner-built Zoom plugin, a Claude plugin for planning, building, and debugging Zoom integrations, kept in Anthropic's `knowledge-work-plugins` GitHub repository. The example page is short, and for further reading it points to two other references, titled "Authorization (official)" and "Get Started".